A matching script at a podcast network pairs each row of a claude.ai spend file with a show by comparing project names. Dozens of rows collapse into one entry because they all carry an identical name.

The file came from **Export CSV** on the spend by project or tag page, under **Organization settings** in claude.ai. That CSV shows **Private project** in place of the name of any project that isn't open to the whole organization, so the repeated text can stand for many different projects.

The script should key on the **Project ID** column, which holds the ID when the export is grouped by project. That ID is also what Claude Platform's project tag endpoints (beta, header `ce-project-tags-2026-10-09`) take, so the developer can keep a table from project ID to show and apply tags from it without depending on names.